**A `409` when reordering RBAC Groups**

A `409` response to a reorder of RBAC Groups in Claude Code managed settings means that the group order changed after the caller last read it. The remedy is a fresh read followed by a retry. Update Claude Code Managed Settings Configuration, a beta Claude API endpoint restricted to Claude Enterprise organizations, can detect the stale read because each reorder pairs the new `rbac_group_order` list with a version string taken from the earlier read. That string is `rbac_group_order_version`.